Changing or removing a message in a live Zoom meeting involves two API endpoints, each listed with an unsuffixed granular OAuth scope and an `:admin` one but no `:master` one. The scopes reference of the Zoom plugin for Claude names them as follows, with the update endpoint's pair first and the delete endpoint's pair second:

```
meeting:update:live_meeting_chat_message
meeting:update:live_meeting_chat_message:admin
meeting:delete:live_meeting_chat_message
meeting:delete:live_meeting_chat_message:admin
```